**How often does the MCP Governance Working Group meet, and how do I find out what's going to be discussed?**

The Model Context Protocol (MCP) Governance Working Group holds one working session a month, lasting 60 minutes. The time goes to doc work, member coordination and scheduled deliberation. For the agenda, watch the `#governance-wg` Discord channel: when items are known, the Leads post it there at least 48 hours before the session. Invites for the meeting come from a project account, and that setup lets any attendee start the session and record it.